**Q: Total beginner here. How does someone get access to the self-hosted version of Claude Managed Agents?**

Access is granted on request, and the route depends on whether your organization already has it.

If it doesn't, contact your Anthropic account team and ask for access to self-hosted Claude Managed Agents.

If you belong to a Claude Console organization that already has access, sign in to the Claude Console at https://platform.claude.com and switch to that organization. The switch matters when you belong to more than one organization, because you need to be in the one that has access.